**`claude_artifact_external_sharing_permission_updated`**

`claude_artifact_external_sharing_permission_updated` is an activity type in the Claude Compliance API activity feed (`GET /v1/compliance/activities`). It records that an organization admin allowed one artifact to be shared outside the organization by link while the organization-wide external sharing setting was off, or that an admin revoked that permission. `claude_artifact_id` holds the tagged ID of the artifact concerned. The `action` field says which change took place, with the listed values `allowed`, `revoked` and `unspecified`.